**Q: Can a flaky hooks folder stop a Claude Code self-hosted runner from starting? We pass `--hooks-dir`, and now and then startup fails.**

It can. A breaking change in Claude Code 2.1.345, dated December 10, 2026, affected self-hosted runners that use `--hooks-dir`: if that folder hangs or errors for 60 seconds, the runner can fail to start, and so can an individual session. Since either can be hit, you may see a running runner with a session that won't come up, or a runner that never starts. When it happens, check whether the folder you pass to `--hooks-dir` was responding and readable during that minute.